**Which values does `_SUPPORTED_CAPABILITIES` accept in Claude Code?**

Variables such as `ANTHROPIC_DEFAULT_OPUS_MODEL_SUPPORTED_CAPABILITIES` tell Claude Code which features a model pinned on a third-party provider supports. They take a comma-separated list built from six values:

| Value | What it turns on |
| - | - |
| `effort` | Effort levels and the `/effort` command |
| `xhigh_effort` | The `xhigh` effort level |
| `max_effort` | The `max` effort level |
| `thinking` | Extended thinking |
| `adaptive_thinking` | Adaptive reasoning, which dynamically allocates thinking based on task complexity |
| `interleaved_thinking` | Thinking between tool calls |

The `xhigh` and `max` levels each have their own value, separate from `effort`. Once the variable is set, Claude Code disables any capability left off the list for that pinned model.